A report that arrives on a schedule is supposed to reach the owner without the owner taking part in producing it. For that reason, Claude is instructed to put no questions to the owner when a recurring pack runs on its saved schedule. The rule, worded "Do not ask anything on a scheduled run," is set by the report-pack skill of Anthropic's Small Business plugin.